Trials that use adaptive randomization, or other covariate balancing/minimization methods, need their randomization description tied to the analysis methods, which means a cross link to Section 9, Statistical Considerations. Writers looking for design techniques that avoid bias are pointed to ICH Guidance for Industry E9 Statistical Principles for Clinical Trials, where ICH is the International Conference on Harmonisation. Both directions appear in Section 6.3 of the NIH-FDA Phase 2 and 3 protocol template in Anthropic's anthropics/healthcare GitHub repository, an asset of the clinical-trial-protocol skill.